**Comparison: two ways to build with Claude on AWS**

Anthropic's on-demand webinar "Enterprise Transformation with Claude on AWS: Paths to Production" names four ways to run Claude on Amazon Web Services (AWS). Two are described as things to build on: Claude Platform on AWS and Claude on Amazon Bedrock. The remaining two, Claude Enterprise in AWS Marketplace and Claude Desktop on Amazon Bedrock, are described as things to roll out and deploy. The table sets the two build paths side by side, following Anthropic's descriptions.

| | Claude Platform on AWS | Claude on Amazon Bedrock |
|---|---|---|
| What it is | Access to the full Anthropic API | Claude served by AWS |
| What AWS does | Handles billing and sign-in | Serves Claude and stays the sole data processor |
| Stated fit | Teams that want frontier developer features from day one | Regulated industries, strict data residency, VPC-isolated workloads |

Each description puts its weight in a different place. For Claude Platform on AWS, Anthropic stresses features: developers get the whole Anthropic API (application programming interface), while payment and login go through AWS.

For Claude on Amazon Bedrock, the stress falls on who processes the data. Because AWS itself serves the model, AWS remains the only data processor. Anthropic lists three situations where this matters. One is work in a regulated industry. Another is strict data residency, meaning firm limits on where data may be located. The third is a workload isolated in a VPC, or virtual private cloud.